**Can our old spend and throughput numbers carry over to the new Claude model?**

*I own the dashboards. An engineer upgraded our model with `/claude-api migrate` and says nothing is left to check, because the tool handled it all.*

Some checking is left, and the tool itself says so. The `migrate` subcommand of the `claude-api` skill, which moves code to a newer Claude model, closes with a checklist of things for the developer to verify personally. Three items typically appear on it:

- integration tests
- prompts that control length
- new cost and rate limit baselines

Your dashboards fall under the last item, so plan to establish fresh baselines on the new model. Ask the engineer for the checklist from that run, and work through the tests and the length-control prompts too before calling the upgrade complete.